**Two unknowns in a hotel housekeeping agent**

Something is off in a hotel's housekeeping agent. The developer expected Claude Fable 5 to check room status from a script and to pick up earlier work on follow-up requests. She can't tell whether either thing happens, so she has been guessing from response times.

Her agent uses programmatic tool calling on Claude Platform, which lets Claude's code call tools inside a code execution container (version `code_execution_20260120` or later). Two pieces of data replace the guessing.

The `caller` field confirms whether a given tool call was programmatic. Checking it on the room status calls settles her first question.

Container IDs show whether containers are being reused properly. Reuse is what maintains state across related requests, so she should monitor the ID from one request to the next and look for a change where she intended the same container.